Diego administers Claude for a university lab's Team plan. He turned on **Only allowed accounts can be linked** on the Git providers page and assumed that researchers' Claude Code cloud sessions would now touch only the lab's repositories. Then a student ran a cloud session on a repository outside the lab's GitHub organization.

The setting governs links, and a link means something specific: once a GitHub account is linked to the Claude organization, Claude can act on its repositories as the Claude GitHub App, for features such as Code Review and Claude Tag. Restricting links restricts that.

Members' own cloud sessions work differently. Members can still connect GitHub to Claude while the setting is on, and their sessions use each member's own GitHub access. Diego should not count on this setting, on Team or Enterprise, to limit which repositories those sessions reach.